**How do I tell which workspace an API key belongs to now?**

Claude Admin API, version `2026-10-21`. Key objects have no `workspace_id`. Where did it go?

**Answer:** It was removed from API key list, retrieve, and update responses, and `scope` carries the information now. There are two cases.

When a key is scoped to a workspace, `scope.workspace_id` holds the actual ID of that workspace. This is also true for the default workspace. When a key is scoped to the organization, there is no `workspace_id` at all, and `scope` is:

```json
{"type": "organization"}
```

Filtering is unaffected: the API key list endpoint still takes the `workspace_id` filter, unchanged.